**Bringing your own use case to the Agent SDK workshop**

Some participants arrive at Anthropic's Agent SDK workshop with an idea of their own for an agent. The workshop's breakouts include an option for them: an empty starting point with access to the whole library of pre-built tools and sub-agents. That option is `freeform/`, located alongside the other breakouts in the `02-breakouts` directory of the `anthropics/agent-sdk-workshop` repository.